**Q: I set up every Windows machine I own with WinGet. Can Claude Code go on that list, and is there any catch?**

Yes, the Claude Code terminal CLI is available through WinGet under the identifier `Anthropic.ClaudeCode`:

```powershell
winget install Anthropic.ClaudeCode
```

The catch is updates. WinGet installations of Claude Code do not auto-update, so you need to run the upgrade command periodically to get the latest features and security fixes:

```powershell
winget upgrade Anthropic.ClaudeCode
```

If you'd rather not remember that step, the native install is the recommended method and updates automatically in the background. In PowerShell, its command is `irm https://claude.ai/install.ps1 | iex`.